The cognate families in the `/claim-chart` skill of Anthropic's claude-for-legal repository are groups of similar structural nouns that Claude is told to flag proactively in patent claims as `structural-term-cognate`. They are barb/thread/projection/ridge/fin/tooth (fasteners and anchors), lumen/channel/bore/passage/conduit (fluidics and catheters), hub/boss/flange/collar/shoulder (mechanical housings), socket/recess/pocket/cavity (fasteners and joints), contact/terminal/pad/lead (electrical and electronic), lens/reflector/window/aperture (optical), wall/member/support/strut/rib (structural) and surface/face/interface (surfaces). The skill states that the list is not exhaustive.